So that shoppers navigate a store the same way in any language, every URL is preserved during translation. The work also extends to items that localization frequently skips: internal cross-language links, canonical URLs, hreflang attributes that indicate language versions, meta descriptions, title tags for search engine optimization, and the structured data in Shopify metafields and metaobjects. Claude handles these content types inside Reversia, an e-commerce translation platform that relied primarily on Claude Sonnet 4.6 when Anthropic wrote its case study.